**How to Follow MCP Changes in Claude.ai and Report Problems**

Anyone who connects an MCP (Model Context Protocol) server to Claude.ai can follow technical changes through anthropics/claude-ai-mcp on GitHub. This repository, titled "Claude.ai MCP Integration," is the communication hub for that integration. It has one route for receiving news and another for sending in bugs and requests.

*To receive announcements only*

The repository describes this option as low noise.

1. Open the Discussions of anthropics/claude-ai-mcp.
2. Choose the Announcements category.
3. Go to any message in the list.
4. Click **Subscribe**.

After these steps, notifications arrive for five kinds of news. Protocol changes are one kind, with SSE deprecation and Streamable HTTP updates as the examples given. The other four are changes in session behavior, new MCP capabilities, breaking changes and deprecations, and security updates.

*To report a bug or ask for a feature*

1. Open the Issues of anthropics/claude-ai-mcp.
2. For a fault, report the bug with the MCP server or the integration.
3. For something missing, request the new feature or the improvement.

The two routes run in opposite directions. The Announcements category in Discussions brings word of changes to the subscriber, and Issues takes the user's bug reports and feature requests to the repository.